**Sending a dated morning greeting from a listener**

A notification that says good morning and states the date takes one line of TypeScript in the email-agent demo (`anthropics/claude-agent-sdk-demos`). On a cron-based trigger, the async `handler` receives `data` with a `timestamp`, plus a `ListenerContext` whose `notify` method displays a message to the user, and it returns `Promise<void>`. The demo's example of this pattern listens for `scheduled_time` under the id `daily_summary`.

```typescript
export const config: ListenerConfig = {
  id: "daily_summary",
  name: "Daily Morning Summary",
  enabled: true,
  event: "scheduled_time"
};

export async function handler(data: { timestamp: Date }, context: ListenerContext): Promise<void> {
  await context.notify(`Good morning! Daily summary for ${data.timestamp.toDateString()}`);
}
```